The `smart_classifier` listener, a TypeScript example script in the email-agent demo of Anthropic's claude-agent-sdk-demos repository, acts on Claude's `classification` of a non-spam email in three steps. It stars the email when `suggestedAction` is `"star"`, applies every suggested label if any exist, and notifies only when the classified priority is `"high"`.

```typescript
if (classification.suggestedAction === "star") {
  await context.starEmail(email.messageId);
}

if (classification.suggestedLabels) {
  for (const label of classification.suggestedLabels) {
    await context.addLabel(email.messageId, label);
  }
}

if (classification.priority === "high") {
  await context.notify(
    `${classification.category.toUpperCase()}: ${email.subject}\n${classification.reasoning}`,
    { priority: "high" }
  );
}
```